Users who want different colors in the Code tab of the Claude desktop app, or a backdrop sitting behind their conversation, can get both through mods. Anthropic announced this ability to restyle Claude Code on the desktop in a Claude changelog post whose title is "Theme Claude Code on desktop".